**Q: Slow checkout page, and I suspect the Claude call. How can I get those calls from PHP to show up in my monitoring tool next to everything else?**

OpenTelemetry tracing covers this. The Anthropic PHP SDK emits a span, which is a trace record of a single operation, for each request that it sends. There is one condition: your application has to register an OpenTelemetry tracer provider. With a provider registered, the SDK produces the spans itself, so you don't write span code around each Claude API call. You can then send those spans to your observability platform. If no Claude spans appear, start by checking that the tracer provider is actually registered in the application that makes the calls.